**When a mod replaces the model Claude asked for**

Claude can request a model for a single Claude Code subagent launch through the per-invocation `model` parameter, which normally ranks first among the sources of a subagent's model. An installed mod can replace that request. If the subagent ends up on a model other than the alias Claude passed, check whether any installed mod sets a model in its `agent.spawn` hook, since a model set there is used instead of the parameter.